**`Anthropic.Beta` types for a TypeScript async-tools program**

`Anthropic.Beta` holds the type names that a TypeScript async-tools program adopts when it calls `client.beta.messages.create` on the Claude Messages API. There are four: `Anthropic.Beta.BetaToolUnion`, `Anthropic.Beta.BetaMessageParam`, `Anthropic.Beta.BetaToolResultBlockParam` and `Anthropic.Beta.BetaContentBlock`. They support the wait tool and the `status` field that marks a slow call as running.

```typescript
const tools: Anthropic.Beta.BetaToolUnion[] = [
  { type: "wait_20261101", name: "wait", max_wait_seconds: 600 },
];
```